Repeated warehouse analysis that speeds up over time is a benefit claimed in the Claude marketplace listing for one plugin, which attributes it to caching. What gets cached are table-to-concept mappings and discovered patterns. The plugin making this claim is Data Engineering, at claude.com/marketplace/plugins/data-engineering, which also handles pipeline authoring and Apache Airflow management.